`http_client` is the argument of `AsyncAnthropic` that selects the aiohttp backend in the Anthropic Python SDK. Setting it to `DefaultAioHttpClient()`, a class imported from `anthropic`, replaces the default `httpx2` backend with `aiohttp` (installed through `pip install "anthropic[aiohttp]"`). The client is opened with `async with`, and requests are awaited inside that block.

```python
import os
import asyncio
from anthropic import AsyncAnthropic, DefaultAioHttpClient


async def main() -> None:
    async with AsyncAnthropic(
        api_key=os.environ.get("ANTHROPIC_API_KEY"),
        http_client=DefaultAioHttpClient(),
    ) as client:
        message = await client.messages.create(
            max_tokens=1024,
            messages=[{"role": "user", "content": "Hello, Claude"}],
            model="claude-opus-5-6",
        )
        print(message.content)


asyncio.run(main())
```